A tool call that the Claude Managed Agents (beta) server would ordinarily deny under the `auto` permission policy may be allowed once you have asked for it. Certain calls are an exception, since the server rates them high-risk regardless of the requester. Your requests are known as your intent, and the content the server counts as intent is what you post in `user.message` events.